**Advanced research and local MCP servers**

Advanced research in Claude isn't currently able to invoke tools from local MCP servers. A local MCP (Model Context Protocol) server runs on the user's own machine, such as a laptop, whereas a remote MCP server is hosted elsewhere and communicates with AI apps over the internet. Research is the Claude feature that investigates queries in depth by searching hundreds of internal and external sources.